**I'm creating a session in the Claude Console and want to add our tunnel, but how do I get an MCP server list I can edit?**

Select **Create new agent** while creating the Claude Managed Agents session on the Sessions page (`platform.claude.com/sessions`). That choice is what lets you edit the list. Next, go to **MCP servers**, click **MCP server**, and open the dropdown menu. MCP tunnels, the research preview feature that connects a workspace to private MCP servers, are placed at the top, ahead of the public connector catalog. The tunnels shown there meet two conditions: they are in the same workspace as the session, and they have at least one active certificate.